**Project document endpoints in the Claude Compliance API**

The Claude Compliance API groups three project document endpoints under the path `/v1/compliance/apps/projects/documents/{document_id}`, where `{document_id}` identifies a single document. One endpoint gets the document's content, a second gets its metadata without the content body, and a third deletes the document for compliance purposes.

```
GET    /v1/compliance/apps/projects/documents/{document_id}
GET    /v1/compliance/apps/projects/documents/{document_id}/metadata
DELETE /v1/compliance/apps/projects/documents/{document_id}
```

The content and delete operations share one URL and differ by HTTP method, while the metadata operation adds a `/metadata` suffix.